When Anthropic has stopped serving one of your end customers on Claude Platform, with no end date, no plan to resume where the measure applies and no way for the customer to clear it, the customer's user profile is under a ban. When service is only limited until the measure ends, so that some requests carrying the profile's ID might still go through, the profile is under a restriction. Both measures are enforcement actions on a user profile.